An unlink can be started from three places in the beta for signing in with Claude, and each one ends the sign-in connection, the lasting link between an app and a user's Claude account. App code can send the user's newest refresh token to the revocation endpoint, `https://auth.claude.com/v1/oauth/revoke`. A developer can use the connection ID in the Claude Console. The user can do it on claude.ai. Whichever route is taken, the unlink cannot be undone.